**Showing other people's video in a Zoom Layers app**

An app that needs to display participants other than the current user has to be in immersive mode, where any participant may be drawn. Camera mode permits only the user's own video. This difference between the two modes, recorded in the Zoom plugin's Layers API reference in anthropics/knowledge-work-plugins, applies to the Zoom Layers API method `drawParticipant`.

```javascript
// Immersive — draw any participant with person cutout
await zoomSdk.drawParticipant({
  participantUUID: 'uuid-from-getMeetingParticipants',
  x: 40, y: 100,
  width: 580, height: 500,
  zIndex: 1,
  cutout: 'person'
});
```